**We already have ZDR on our direct Claude API organization. Does it apply automatically once we set up Claude Models on Google Cloud (Anthropic managed)?**

It doesn't. A zero data retention (ZDR) arrangement held by another Anthropic organization does not carry over to the organization you use for Claude Models on Google Cloud (Anthropic managed). Setting up that offering creates a new Anthropic organization for your Google Cloud project, separate from any your company already has.

To get ZDR for the new organization, request it through your Anthropic account representative. While you're talking, ask which models it would cover, because a ZDR arrangement might not apply to every model.